Not knowing a subject well enough is the largest obstacle people face when they try to check Claude's work. That conclusion, that missing domain expertise outranks other barriers, rests on answers about discernment from 129 Claude Academy participants. It is reported in "Anthropic Education Report: How people check Claude's work", one of four Anthropic Education Reports in "Collaborating with AI".